**Q: Someone in the meeting wants to start the AI summary. How do I see who asked and accept or reject it? Zoom SDK, Windows.**

Handle `onSmartSummaryStartRequestReceived`. The Zoom Meeting SDK for Windows fires it when another user asks to start Smart Summary, Zoom's AI-generated meeting summary feature, and passes an `IMeetingApproveStartSmartSummaryHandler*`. Calling `GetSenderUserID()` on the handler returns the requester's ID as an `unsigned int`. The app then answers with `Approve()` or `Decline()`. The Zoom plugin's example in Anthropic's knowledge-work-plugins repository null-checks the handler and approves, noting the decline option in a comment:

```cpp
void onSmartSummaryStartRequestReceived(
    IMeetingApproveStartSmartSummaryHandler* handler) override 
{
    if (handler) {
        unsigned int requesterId = handler->GetSenderUserID();
        handler->Approve();  // or handler->Decline();
    }
}
```